`~/.claude/settings.json` is named in Claude Code's message that `claude import` is not yet available, but it covers little of an import. Of the configuration that `claude import` carries, this file holds only the permission mode, and Claude Code doesn't read MCP servers from it. Where feature-flag fetching stays off and the command can't be used, set up the rest manually: add MCP servers with `claude mcp add`, and create the `CLAUDE.md` files, skills and commands, and subagents you want to carry over.